**Pre-merge checklist: the live loop of a Claude Managed Agents client (TypeScript)**

Use this list on any change to the code that tails a session's event stream after the history from `events.list()` has been read into a set of seen IDs. The expected loop is:

```ts
for await (const event of stream) {
  if (!('id' in event)) continue
  if (!seenEventIds.has(event.id)) {
    seenEventIds.add(event.id)
    handle(event)
  }
  if (event.type === 'session.status_terminated') break
  if (event.type === 'session.status_idle' && event.stop_reason.type !== 'requires_action') break
}
```

1. **Items without an ID are skipped first.** Live previews have no `id`, which is why the loop begins with the `'id' in event` test.
2. **The seen-ID test encloses `handle()` and nothing else.** Reject a version that calls `continue` on a duplicate. When the terminal event was part of the history response, that `continue` jumps over the breaks and the loop never exits.
3. **Idle is read together with its stop reason.** A status of `idle` doesn't establish that the turn is finished; the `stop_reason` of the latest idle event does. With `requires_action` the loop goes on. Any other reason ends it, and so does `session.status_terminated`.
4. **The caller can tell a break from a plain ending.** The server may end a quiet stream without an error. When the stream ends or throws before either break, the caller opens a new stream, lists the history and dedupes again.
5. **Replayed calls are filtered.** History contains calls that were already dealt with. The client must not start one that has a result, or one that its own record shows it started, and it answers the rest. Async tools have separate reconnect guidance, which this checklist doesn't cover.